Identifying the person behind a spend row means reading a tagged ID such as `user_01WxYzAbCdEfGhJkMnPqRsTu` from `user_id`, plus `name` and `email_address`, both of which become null for an unavailable or deleted account. A boolean, `deleted`, is true for deleted accounts and no others. In the Claude API's beta List Effective Spend Limits response, available to Claude Enterprise organizations at `GET /v1/organizations/spend_limits/effective`, these fields belong to the row's `actor` when it has `"type": "user_actor"`. The other actor variant, `scoped_api_key_actor`, stands for a scoped Admin API key.